Olga added a small OS configuration profile for Claude Code to the company's laptops to set a single option. A day later, developers report that the folder and network restrictions in the desktop app's coding sessions seem to be gone, even though she never touched them.

This is the default behavior of Code, the embedded Claude Code interface in Claude Desktop on third-party (3P). When a Code session has any of Claude Code's own managed settings (a `managed-settings.json` file, an OS configuration profile, a Windows registry policy, or server-managed settings with the Claude API), Claude Code treats them as the administrator policy. It then ignores the managed policy values from Claude Desktop, such as the sandbox. The exception is a Code session that gets `code` settings from a Claude apps gateway. Always applied keys, like the provider and models, are unaffected. To keep both, Olga merges the two policies.